**I heard Anthropic interviewed someone from RAINN about Claude. Who was it, and what was the conversation about?**

Anthropic spoke with William Bondurant, CTO of RAINN (the Rape, Abuse & Incest National Network), and published the conversation as a customer Q&A in its Beneficial Deployments category. The page lists RAINN as a small organization located in North America. Bondurant leads the engineering work that extends RAINN's reach to new channels, including a hotline interface on encrypted messaging platforms like Signal. The interview, edited for length and clarity, covers how RAINN's engineering team uses Claude Code to build infrastructure for crisis support while the crisis support itself stays fully human.